**`unsafe_category_definitions`: the mapping that replaces `unsafe_categories`**

`unsafe_category_definitions` is a Python mapping from each unsafe category name to its definition. In Anthropic's moderation code for the Claude API, it takes the place of the earlier `unsafe_categories` collection, which held names alone. The mapping is flattened to one category and definition per entry, then inserted between `<categories>` tags, while the text under review goes between `<message>` tags. Claude therefore receives names and definitions together. The prompt below is an excerpt:

```python
unsafe_category_str = "\n".join(
    f"{category}: {definition}"
    for category, definition in unsafe_category_definitions.items()
)

assessment_prompt = f"""Message:
<message>{message}</message>

Unsafe Categories and Their Definitions:
<categories>
{unsafe_category_str}
</categories>"""
```